**My Claude Managed Agents session with a memory store works on a self-hosted environment with the first-party API. Why does Claude Platform on AWS refuse to create the same session?**

That combination isn't allowed there. On Claude Platform on AWS, a session running on a self-hosted environment has no ability to attach memory stores, and a session that includes one gets rejected when you create it.

The restriction is limited to self-hosted environments. Sessions on cloud environments in Claude Platform on AWS attach memory stores normally. Your setup worked before because first-party Claude Managed Agents permits memory stores for both kinds of environment, cloud and self-hosted. On Claude Platform on AWS, either remove the memory store from the self-hosted session or run the session on a cloud environment.